A platform engineer screens every shell command that her Claude Code agent proposes, using a Python function that consults a deny list. Her concern is the day that function itself breaks: she wants the command stopped rather than run unchecked.

The Python Agent SDK covers this with the `on_failure` field of `HookMatcher`, the dataclass that attaches hook callbacks to events or tools. The field accepts `"continue"` or `"block"` and defaults to `None`. Setting `on_failure="block"` blocks the action when a callback fails, which is the behavior she wants for a guard on the `Bash` tool:

```python
async def screen_command(input, tool_use_id, context): ...

guard = HookMatcher(
    matcher="Bash",
    hooks=[screen_command],
    on_failure="block",
)
```

She uses this matcher with `PreToolUse`, the event called before tool execution.